When an organization configures a provider and its desktop Claude app sends model inference through that provider, the setup has a specific name in Anthropic's changelog: Claude Desktop on third-party, abbreviated 3P. The organization is the party that configures the provider. This is also the setup for which a built-in browser, off by default, was announced as available on Sep 17, 2026.